**Moving the review crew's model loop to Claude Managed Agents**

The pull request review crew in Anthropic's pr-review-crew quickstart can run its model loop on Claude Managed Agents without changing the crew itself. Its tools do not move with it: each one keeps running in your own job, which is why none of the default runtime's setup can be skipped. Two files, `managed.py` and `managed_tools.py`, make up the adapter that does this. It is switched on with one setting:

```bash
CREW_RUNTIME=managed
```